User IDs from List organization users are the input for a custodian export in the Compliance API (Claude Enterprise). For a legal hold on named custodians, the people whose chats are held, pass 1–10 IDs to List chats as `user_ids[]`, and the export comes back ordered by `created_at`.

```bash
curl --fail-with-body -sS -G \
  "https://api.anthropic.com/v1/compliance/apps/chats" \
  -H "x-api-key: $ANTHROPIC_COMPLIANCE_ACCESS_KEY" \
  -H "anthropic-version: 2026-10-21" \
  --data-urlencode "user_ids[]=user_01WxYzAbCdEfGhJkMnPqRsTu" \
  --data-urlencode "created_at.gte=2025-06-01T00:00:00Z" \
  --data-urlencode "limit=100"
```

Following the same custodians by update time works differently: run the organization-wide `order_by=updated_at` walk and select their chats from it.